An online furniture retailer generates descriptions for thousands of products, each request opening with the same brand style guide. The developer submits everything in one asynchronous job and wants the style guide processed as cheaply as possible.

Prompt caching on Claude Platform reuses a shared prompt prefix, and the most cost-effective way to use its 1-hour cache with the Message Batches API is to work in two stages:

1. Gather the message requests that share a prefix, here the style guide.
2. Send a batch holding a single request with that prefix and a 1-hour cache block. This writes the prefix to the 1-hour cache.
3. Monitor the job, which is required to know when it completes.
4. Submit the remaining requests as soon as it finishes.

The order matters because batch requests can run concurrently and in any order. Writing the prefix first improves hits, which remain best-effort in batches.